Yuki runs recruiting operations and asked a developer to have an agent pull each applicant's name and email from cover letters. Letters that include an email address go through. Letters without one tend to end in an error.

The developer used structured outputs in the Claude Agent SDK, which validates the agent's final answer against a JSON Schema, and marked both fields as required. A schema should match what the task can really supply: when some information might be missing, that field should be optional. In JSON Schema terms, the property stays defined but is left out of `required`. In TypeScript:

```typescript
const contactSchema = {
  type: "object",
  properties: {
    name: { type: "string" },
    email: { type: "string" }
  },
  required: ["name"]
};
```

Passed as `outputFormat: { type: "json_schema", schema: contactSchema }`, this lets the agent fill in what it finds and omit `email` when a letter has none.